**Troubleshooting: a Claude Code tool call is blocked although you allowed it**

*Symptom:* You added an entry to `permissions.allow` in `~/.claude/settings.json`, yet Claude Code still denies the call or asks about it.

**Check for a deny or ask rule.** A permission rule matches on tool name and argument pattern, then allows, asks or denies. Evaluation runs deny, then ask, then allow, and it stops at the first match. An allow entry never gets its turn if a deny or ask rule matches the same call.

**Look in every settings layer.** Claude Code reads configuration from five layers, listed from highest precedence to lowest:

1. Managed policy, enforced org-wide
2. Settings passed with the `--settings` flag
3. Local settings, `.claude/settings.local.json`
4. Project settings, `.claude/settings.json`
5. User settings, `~/.claude/settings.json`

Your edit went into the lowest layer. Most lists, `permissions.allow` among them, merge across files, so your entry is combined with the others. The rule that matched first may live in a file you have not opened. User and project settings cannot override managed settings.

**Confirm the permission mode.** Rules are layered on top of the session's baseline approval behavior, the permission mode. If the CLI, the VS Code or JetBrains extension, or the desktop app shows Manual, you are in `default` mode; `manual` is an accepted alias for that value.

**Consider the sandbox.** When a Bash command is approved but cannot reach a file or the network, sandboxing may be involved. It isolates the Bash tool's filesystem and network access at the OS level and is a separate layer from permission rules.